**Finance wants a monthly export of our Claude usage and spend. We're on Claude Enterprise. What do I call, and does the key need anything special?**

Build the export on the Usage and Cost Analytics API, which tracks an organization's usage and costs. It's in beta. For a Claude Enterprise (claude.ai) organization, the key you call it with must carry the `read:analytics` scope.

Older scripts may reference the similarly named Usage and Cost API, without "Analytics" in the title. That one is the legacy API for the same kind of data. The Usage and Cost Analytics API is what Claude Console organizations use for usage and cost tracking as well.